One model in Anthropic's November 2026 research evaluation faced a shorter task list than the rest. Pre-release Claude Fable 5.2, at `low`, `medium`, and `high` effort, skipped four biology tasks and worked on 46 of 50. The released models, which had production safety classifiers switched on, were Claude Sonnet 5.5 at `high`, Claude Opus 5.5 at `medium`, and Claude Fable 5.1 at all three effort levels. Adaptive thinking on the Messages API was common to every setting. These were the conditions of Anthropic's runs on DeepResearch Bench II, a rubric-graded research benchmark.